**Q: What does Anthropic's Life Sciences AI Adoption Index actually measure?**

Nine dimensions. The Life Sciences AI Adoption Index, a pre-pilot self-assessment in Anthropic's Enterprise AI Transformation Guide for Life Sciences, asks an organization to score itself on:

1. Executive commitment
2. Data infrastructure
3. Technical capabilities
4. Regulatory and compliance readiness
5. Change management
6. Cross-functional collaboration
7. AI and ML maturity
8. Validated data and IP governance
9. Budget and resources

Each of the nine gets a score from 1 to 6, grouped into Building foundation (1–2), Growing capability (3–4) and Transformation ready (5–6).